A team on Claude Platform may want a script or another program to manage the resources of its organization. Programmatic management of organization resources has been offered since November 21, 2024, the day Anthropic released the interface built for that purpose, which is named the Admin API.